**Q: We're building a homework helper on Anthropic's API and kids will be typing into it directly. Does Anthropic have any rules for that situation?**

Yes. Anthropic has guidelines for organizations serving minors, and they apply to any organization that gives minors the ability to directly interact with a product incorporating Anthropic's API(s). A homework helper that children type into fits that description. Such organizations should put safeguards in place in three areas. The first is additional technical measures, meaning safety features suited to your own product. The second is regulatory compliance with child safety and data privacy rules. The third is disclosure, which means telling users that they are interacting with an AI system and not a human.